After submitting a bulk set of prompts, a data engineer named Olek reruns a notebook cell by hand every few minutes to see whether the work is done, then runs another cell to print answers. He wants one step that waits and then continues.

The Message Batches API is asynchronous, so waiting means polling. The Claude Cookbook batch processing example (October 8, 2024) chains two helper functions built on the Anthropic Python SDK. A trimmed version, where `client` is `anthropic.Anthropic()` and `response` came from `client.beta.messages.batches.create`:

```python
import time

def monitor_batch(batch_id, polling_interval=5):
    while True:
        batch_update = client.beta.messages.batches.retrieve(batch_id)
        if batch_update.processing_status == "ended":
            return batch_update
        time.sleep(polling_interval)

def process_results(batch_id):
    for result in client.beta.messages.batches.results(batch_id):
        print(result.custom_id, result.result.type)

batch_status = monitor_batch(response.id)
if batch_status.processing_status == "ended":
    process_results(batch_status.id)
```

`monitor_batch` checks every five seconds by default and returns once the batch ends, and result handling follows automatically.